**Working with fundraising data in conversation**

A nonprofit team that wants to ask about its fundraising numbers in a chat, without exporting files, opening dashboards or moving between browser tabs, has an option in the Claude marketplace if its data lives in Givebutter, a fundraising and donor management platform. The link between that account and Claude is the Givebutter app, which lets staff put their questions to Claude and work with the data through conversation.